A part-time bookkeeper for a community health nonprofit gets a message from the director: gather whatever shows our size, finances and coverage before we apply for anything. He needs a definite list.

One exists in the capacity part of the organization profile used by grant-rfp-writer, a skill in Anthropic's Small Business plugin. It covers:

- annual budget or revenue
- staff count
- service area
- bonding capacity
- insurance limits and carriers
- audit status and the most recent audit date
- the indirect cost rate, and whether it is federally negotiated
- accounting system adequacy, where a funder tests it

The profile is built once and read by every later step of the skill, so these figures are entered a single time. Two items still need watching: insurance certificates are annual, and funders date-check the most recent audit.